Nobody at the comic-book lettering studio gets pinged when the agent stops for approval, although the server logs show notifications arriving and passing verification. The condition in the developer's Python code, run on the parsed JSON, never matches:

```python
if payload["type"] == "session.status_idled":   # never true
```

Claude Managed Agents webhooks are signed POSTs from Anthropic about resource state changes, and their envelope has two `type` fields. The outer one is just `"event"`, which says nothing about what happened. The kind of event is in `data.type`, with values such as `"session.status_idled"`. Using the event returned by the Python SDK's `client.beta.webhooks.unwrap()`:

```python
data = event.data
match data.type:
    case "session.status_idled":
        session = client.beta.sessions.retrieve(data.session_id)
        ping_editor(session)
```

Subscriptions in the Console are also set per `data.type`, and an endpoint receives only the types it is subscribed to.